Commuters use a study app that generates long chapter summaries with Claude Haiku 4.5 (`claude-haiku-4-5-20251001`). When a train enters a tunnel, the text stops mid-paragraph, and the app's retry button wipes the screen and regenerates everything from the first word.

For Claude 4.5 models and earlier, a streaming Messages API request cut off by network issues, timeouts or other errors can be resumed from the point of interruption, which avoids re-processing the entire response. The app keeps the text already received, sends it in a new request as the start of an assistant message, and streams the remainder.

There are limits. Tool use and thinking blocks cannot be partially recovered, so resumption starts from the most recent text block. An interrupted stream with structured outputs or strict tools must be discarded and the request sent again. Claude 4.6 and later models use a user message asking to continue instead.